`conversation_tokens` is the size estimate in Anthropic's Python example of keep-tail compaction (Claude API, beta `compact-2026-09-04`), which summarizes older turns and keeps recent ones word for word.

```python
COMPACT_AT_TOKENS = 2000
conversation_tokens = response.usage.input_tokens + response.usage.output_tokens
```

Output tokens are added in because the latest reply becomes part of the following request. The value 2000 is deliberately small so that a brief demo reaches it. A real application sets the threshold close to its actual input budget.